Pointing Claude Enterprise Inference hooks at an address that isn't allowed gives one of two errors, depending on how the AI security server's URL is written. When a hostname merely resolves to such an address, you see the transport error, `DlpWebhookTransportError`. When the URL's host is itself `localhost`, an IPv6 address, or a private or internal IP address, you see `DlpWebhookDisallowedAddressError`, a failure that counts toward the enforcement-stopping circuit breaker unless shadow mode is active.